A solutions architect at a furniture retailer has been asked to connect the company's support operation to its website, its mobile app and its CRM. Before she estimates anything, she wants to see which integration shapes are already mapped out.

The Zoom plugin, a partner-built Claude plugin in Anthropic's knowledge-work-plugins GitHub repository, helps plan, build and debug Zoom integrations. Its contact-center skill has a high-level scenarios file, `skills/contact-center/scenarios/high-level-scenarios.md`, which outlines five Zoom Contact Center patterns:

1. An agent notes app in Contact Center.
2. A web chat campaign launch.
3. Mobile chat and video with the native SDK.
4. A campaign-mode channel router.
5. A Smart Embed CRM integration.

Each pattern states a goal and then a numbered flow. The architect can match her website work to the second pattern, her app to the third and her CRM to the fifth.